A portfolio analyst knows that a client pledged money to a private fund, yet the firm's combined reporting system shows a blank where the pledged amount should be. She wonders whether a generated brief would print zero.

The alts-brief skill in Anthropic's Claude for Financial Advisors plugin anticipates this with Addepar. It describes Addepar as showing public and private holdings in one view, with lookthrough into the underlying holdings of private funds. Addepar names the funds it holds, classifies them by strategy and vintage year, and is the path for capital calls, cash coverage and reconciliation. The skill warns, however, that commitment and unfunded figures may come back empty there. It tells Claude to take those figures from another alts platform that returns them (iCapital or CAIS) or to mark the cells, rather than report a zero as though the household had no commitment.